Pelanor is a small software company based in Europe. Its product is an AI-powered FinOps platform, meaning a tool for understanding and managing cloud spending, and it is built on Claude through the Claude Platform. According to Anthropic's customer case study, enterprises use Pelanor to understand what they spend on cloud infrastructure instantly, by holding real-time natural language conversations about their costs instead of performing manual analysis.